**I've always treated each Claude API call as independent, so I can edit any parameter from one call to the next. Same when resuming a paused turn, surely?**

That assumption doesn't carry over. With Resumable Messages, the paused request and the requests that resume it belong to one turn, and the feature has rules about which request fields can change between them. Before altering a field mid-turn, confirm that it is among the fields allowed to change.

One related rule concerns `messages`. A paused response lists its unfinished block in `incomplete_content`, with a type such as `incomplete_text`. That list is for information only, and its items must not be sent back in `messages`.

Resumable Messages is in beta (header `resumption-2026-10-08`) on supported models, including `claude-opus-5` and `claude-haiku-5-5`, so its beta terms apply.